A few survey responses failed in the overnight bulk run that a market-research tool sends to Claude. The Ruby developer wants the log to say what kind of failure each one was, and is unsure how deep in the returned object that detail sits.

For Message Batches in the Claude API Ruby SDK, a failed request shows up as a result whose `type` is `:errored`. The error type is nested two levels down, at `result.error.error.type`. The word `error` appears twice on purpose:

```ruby
client.messages.batches.results_streaming(batch.id).each do |entry|
  result = entry.result
  if result.type == :errored
    puts "[#{entry.custom_id}] #{result.error.error.type}"
  end
end
```

Logging the error type next to `entry.custom_id`, the label assigned when the request was submitted, tells the team which survey response failed and with what type of error.